**Q: We spin up new Slack channels with a consistent naming scheme all the time. Can Claude join them without someone inviting it each time? What about ones we already have?**

Yes, through auto-join channel patterns, which an Owner of your Claude organization can set. With a pattern in place, the Claude Slack app joins a public channel whose name matches at the moment the channel is created or renamed.

For channels that already exist, the relevant setting is the channel-name prefix for on-call. When an Owner adds such a prefix, Claude also joins the existing public channels that match it. Both mechanisms cover public channels only.